**What pairs with the assistant's tool call in my saved history?**

*New here! I'm copying messages from the streaming Python tool runner so I can restart it after errors. I've got Claude's turn asking for a tool. What's the other half, and where does it come from?*

The other half is a user turn that holds the `tool_result`. On the Claude API's beta tool runner, `runner.generate_tool_call_response()` runs the tools and returns that turn. Call it only when the assistant turn's `stop_reason` is `tool_use` or `pause_turn`.

```python
tool_turn = runner.generate_tool_call_response()
if tool_turn is not None:
    history.append(tool_turn)
```

The `None` check exists because a paused turn has no tool results to add. Skipping the append otherwise breaks your restart: the API rejects a history in which a continued turn lacks its tool-result half.